**Three security practices noted for maintainers**

Preventing injection by validating all inputs, restricting Bash through `allowed-tools`, and keeping credentials out of the command file are three security practices documented for an example Claude Code slash command. The `allowed-tools` setting is a field in the command's YAML frontmatter, which a template from the same guide writes as:

```markdown
allowed-tools: Read, Bash(git:*)
```

All three practices are listed under SECURITY CONSIDERATIONS in the sample maintenance notes comment from the command-development skill of the plugin-dev plugin.